Daniel, a junior developer at a fitness startup, is reviewing how the embedded Zoom support chat reports ordinary activity to the iOS app. He sees that exits have their own path and wonders how other events cross over and in what format.

The Zoom plugin in Anthropic's knowledge-work-plugins repository answers this in its iOS JS bridge pattern with the `commonHandler`. It sits beside `exitHandler` on `window.zoomCampaignSdk.native`. Its `handle` function receives an event `e`, serializes the whole event with `JSON.stringify`, and posts the result to the message handler `commonMessageHandler`:

```js
commonHandler: { handle: function(e) { window.webkit.messageHandlers.commonMessageHandler.postMessage(JSON.stringify(e)); } }
```

Native code therefore gets a JSON string rather than a JavaScript object. This differs from the exit handler, which posts the fixed string `'close_web_vc'` to `zoomLiveSDKMessageHandler`. Daniel's Swift side should expect JSON text on `commonMessageHandler`.